**Using `source` and `title` from a `search_result_location` citation**

The `source` and `title` fields of a `search_result_location` citation give back the values an app sent in its `search_result` block, the Claude API format for a retrieved document. The app uses `source` as the link target and `title` as the link's label. Take a citation with these fields, in Python:

```python
"source": "help.example.com/returns",
"title": "How to return an item",
```

From them, a store's app can show "You can start a return from the Orders page" followed by a link labeled "How to return an item" that leads to help.example.com/returns.